**If a command prints a huge log, Claude Code just chops off the end and Claude never sees it, right? I've been splitting my output into pieces to get around that.**

That was the older behavior. Claude Code 2.1.2 (January 9, 2026) made two related changes. Large bash command outputs were changed to be saved to disk instead of truncated, which allowed Claude to read the full content. Large tool outputs got the same treatment: they were persisted to disk, with full output access provided through file references. Your workaround targets the truncation that this release replaced. Run `claude --version` to confirm that you are on 2.1.2 or later before you drop it.